An hour before a tournament, an esports league's engineer needs Claude to reach one more stats server. Her request for a new rule is refused, and she doesn't want to remove anything that teammates depend on:

```text
the bundle holds as many Bundle Domains as it can
```

The code is `domain_limit_exceeded` (status `400`) from the Claude Tag API, available in beta to Claude Enterprise organizations only, with the header `anthropic-beta: experimental-claude-tag-2026-10-21`. The Bundle is at its limit of domain entries, the rules that allow or block hosts.

She can avoid creating an entry altogether by adding the host to an existing one. That entry must have the action, ports, methods, and paths that she wants for the new server, so she compares all four before updating it. If none fits, the other route is to delete an entry first and then add hers.